**Our release pipeline pushes agent changes several times a week. Do the cron jobs that use that agent follow along automatically?**

They don't. A Claude Managed Agents scheduled deployment (beta, header `managed-agents-2026-04-01`) keeps its agent version even when the agent changes, so later firings continue to use the version it already has. To move it forward, update the deployment and pass the same agent ID in the `agent` field. The ID is unchanged, but that update puts the deployment on the agent's latest version. Add it as a pipeline step after the agent update.

You can confirm which version a firing used in its deployment run record:

```json
"agent": { "type": "agent", "id": "agent_01ghi789", "version": 3 }
```